**Troubleshooting: looking for Claude Fable 5.1 information in the wrong place**

*Symptom: a search of the system card does not settle what prompt Claude Fable 5.1 uses on claude.ai.*
The system card and the system prompt are different publications. The prompt that Claude Fable 5.1 runs with on claude.ai and the Claude apps is posted by Anthropic in the Claude Platform release notes. Go to https://platform.claude.com/docs/en/release-notes/system-prompts/claude-fable-5-1.

*Symptom: a colleague is hunting for a system card devoted only to Claude Mythos 5.1.*
Claude Mythos 5.1, which offers the capabilities of Claude Fable 5.1 only to organizations verified through Anthropic's verification programs, is documented together with Claude Fable 5.1. Send the colleague to the one card that the two models have in common: https://www.anthropic.com/claude-fable-5-1-mythos-5-1-system-card. Safety evaluations and deployment decisions for both are its subject.

*Symptom: configuration files show several different identifiers for Claude Fable 5.1.*
The model ID depends on the platform:

| Platform | Model ID |
| :-- | :-- |
| Claude API | `claude-fable-5-1` |
| Amazon Bedrock | `anthropic.claude-fable-5-1` |
| Amazon Bedrock (bedrock-runtime) | `global.anthropic.claude-fable-5-1` |
| Microsoft Foundry | `claude-fable-5-1` |

Match each file to the platform that it targets. If the remaining confusion concerns aliases or pinned snapshots, read "Model IDs and versioning" at https://platform.claude.com/docs/en/about-claude/models/model-ids-and-versions, the Claude Platform page that explains how model IDs, aliases and pinned snapshots operate.